**Working in a niche language without tripping safeguards**

Explaining a language before asking for help with it lowers the odds of a mistaken block. If a project uses a language that few developers know, include background on what it is and how it operates, for instance by making its documentation available to the model. This addresses a specific cause of safeguard false positives on Claude Fable 5.1, the lesser-known programming language case, in which an innocent request may come back with `stop_reason: "refusal"`.